Following the state of a Claude Managed Agents session on Amazon Bedrock (beta) comes down to four situations, each with its own event on the session stream. An agent waiting for the user's input is announced by `session.status_idle`, and one busy with work by `session.status_running`. Recovery from an error state, with execution scheduled again, appears as `session.status_rescheduled`. An ending, whether from completion or from an error, appears as `session.status_terminated`.